Step 1 of the Configuration Interaction Audit, stage 3 of the attack-surface-analysis skill in the Claude Security plugin for Claude Code, begins by recording the pin given in Claude's starting instructions; every claim is relative to that pin. When a stage-2 handoff exists, Claude compares the handoff's pin with its own before using anything else in it. The handoff's authentication boundary locations and recorded enforcement points seed the enforcement-point inventory of step 2, but only as leads to verify against the code, never as substitutes for that inventory.